Custom layout, large searchable lists, visual content and live updates are four needs that a flat form cannot meet. In the Model Context Protocol (MCP), a flat form is what elicitation offers, since the host draws a native form from a schema the server sends. When a developer's server has any of those needs, the instructions in Anthropic's `build-mcp-server` skill (mcp-server-dev plugin) direct Claude to recommend an MCP app, whose widgets render in the chat, and to pass the work on to the `build-mcp-app` skill.